The Figma plugin is an entry in the Claude plugin marketplace on claude.com. It connects Claude Code directly to a user's Figma design files. The listing describes its aim as bridging the gap between design and development, and it summarizes the integration as a way to access design files, extract components, read tokens and translate designs to code.